An AI agent can misuse permissions that it legitimately holds, and Anthropic says traditional access controls won't prevent that. Monitoring has a related requirement: some attacks are designed to succeed through persistence rather than through exploitation, and monitoring needs to account for them. Both cautions apply to organizations deploying agents and are stated in Anthropic's guide "Zero Trust for AI agents."